Recruiters at a staffing agency open Claude and find none of the candidate-search tools they were told to expect. The developer who added the connector checks the admin page in claude.ai, sees **Ready**, and concludes that the fault must lie in the MCP server's code.

That conclusion comes too early. With an MCP tunnel in Claude Enterprise, **Ready** on the tunnel's page doesn't show whether the tunnel client, the component of the installed tunnel stack that connects to the tunnel, is connected. When adding a connector fails or no tools appear, that connection is the first point to check, and it needs a check of its own.

If the tunnel client never connects, its `doctor` command shows which check fails. Once the connection is confirmed, the remaining points follow in order: the tunnel's organization, its certificate, the connector URL's subdomain, and the URL's path.